Novelists using a drafting assistant keep a "story bible" file and paste it in by hand at the start of each session. When they forget, the assistant no longer knows that a character was renamed last week or that the ending moved to Lisbon.

Those facts disappear when the context window resets. Claude Platform's memory tool addresses exactly this by giving Claude a place to write facts down and retrieve them later, across conversations. It suits any agent that must remember prior sessions, such as a support agent recalling a customer's earlier issues or a project assistant tracking decisions made last week. A drafting assistant that follows plot decisions is the same kind of case.

```json
{
  "tools": [{ "type": "memory_20250818", "name": "memory" }]
}
```

Any other tools the assistant uses go in that same array.